Midway through setup, the sole lawyer at a young software company is asked at what point a dispute gets reported upward. No such rule exists yet, and she says, "I don't have that yet." The cold-start-interview skill of Anthropic's litigation-legal plugin tells Claude how to handle this. It is not to pretend the gap isn't there: the skill says it is better to leave `[PLACEHOLDER]` honestly than to invent a threshold. Nor is Claude to fight her on it; the instruction is to note the answer and move on. Her practice profile, the file recording her setup answers, keeps the marker until she fills it in, either by editing the file or by running `/litigation-legal:cold-start-interview --redo`.